**I own the gateway, another team owns the agent servers. What's my checklist before they restart and traffic starts flowing?**

For self-hosted Claude Managed Agents, get three things right on the gateway before the servers restart.

1. **Thinking.** In Claude API requests, forward the entire `anthropic-beta` header and the `thinking.block_binding` request field. These let models keep their earlier thinking.
2. **Streaming.** Relay streamed replies as they arrive. Otherwise, long replies can fail.
3. **Caching.** Ask the server team which provider they chose. If they keep the default provider, your gateway should add no `cache_control` breakpoints. If they set `inference.provider` to `gateway`, it can add one at most. Going over the limit can make some turns fail.